**How do I get an interactive calculator onto an ActVox page from Claude?**

Use actvox-html-page, a skill in the ActVox plugin listed in the Claude marketplace. It is intended for when a user wants an interactive chart, calculator, dashboard, comparison or other HTML block on an ActVox page. The skill builds one self-contained `interactive_html` block, and it then checks that the block renders. A calculator is one of the cases that its description names directly. For a written document such as a report or memo saved as an ActVox page, the plugin has a different skill, actvox-document.